**Q: Heredoc fan here. Show me the YAML that kicks off a Claude Managed Agents session from a shell script with `ant`?**

Pass it on stdin to `ant beta:sessions:events send`, with the session's ID in `$SID`:

```sh
ant beta:sessions:events send --session-id "$SID" > /dev/null <<'YAML'
events:
  - type: user.message
    content:
      - type: text
        text: Summarize the repo README
YAML
```

The top-level key is `events:`, and it holds a list. For a kickoff, the list has one item of `type: user.message`. That item's `content` is also a list, here with a single entry of `type: text` whose `text` is your prompt. The `> /dev/null` discards the output of the send command, since the loop reads the agent's reply from the event stream. Open `ant beta:sessions:events stream` and wait a moment before sending, because the stream delivers only events emitted after it opens.